**Design note: the Human Resources plugin as a base for debrief skills in Claude Cowork**

*Scope of the plugin.* The Human Resources plugin for Claude Cowork addresses people operations broadly. Recruiting, onboarding, performance reviews, compensation analysis and policy guidance all fall within it.

*What it provides for recruiting.* Among the recruiting skills that ship with it is `/recruiting-pipeline`, whose job is to track and manage recruiting pipeline stages. For an interview debrief, the meeting where a panel compares its scorecards on a candidate, these skills arrive with a useful structure in place: they compare scorecards against a rubric and bring out where interviewers agree and where they split.

*Why the shipped skill is not the finished one.* A plugin skill is a starting point, meant to be customized with a team's own practices and expertise. There are two ways to do that through conversation. One is to edit the plugin's skill with feedback. The other is to save the work done in a task as a new skill. This prompt names both:

```
Make what we've done in this task so far into a skill, or edit the /recruiting-pipeline skill with my feedback.
```

The conversation takes a few minutes, and afterward the skill applies the user's standards each time it runs.

*What stays attached for recurring work.* For someone running debriefs weekly, a Cowork project created from the role folder keeps the rubric and instructions in place.

*What it connects to.* Cowork can work directly with a user's systems through connectors, configured at Customize → Connectors, with the user controlling permissions and access.